A company that plans to offer zero data retention to its own customers on Claude Platform may be unsure whether its organization already has the required arrangement. The check uses a new workspace: find that workspace's retention setting on the Claude Console's Data retention page (platform.claude.com/data-controls/retention). That setting reveals whether the organization has Legacy ZDR, which is a prerequisite when traffic for eligible end customers is split off by workspace.